**Announced the next step, made no tool call. Restart the session?**

*With Claude Fable 5 I've been scrapping the conversation whenever this happens late in a long run.*

Keep the session. Replying "continue" or "go ahead and do it end to end" is enough. This early stopping is rare and shows up deep into long sessions, either as a bare "I'll now run X" with no tool call or as a permission request when the model already has enough to proceed.

Pair that nudge with a checkpoint instruction, which defines when a pause is appropriate:

```text
Pause for the user only when the work genuinely requires them: a destructive or irreversible action, a real scope change, or input that only they can provide. If you hit one of these, ask and end the turn, rather than ending on a promise.
```

Autonomous pipelines should also get a system reminder saying that no one can answer mid-task.